**HubSpot `meetings` object**

The `meetings` object is a HubSpot engagement type managed through `/crm/v3/objects/meetings`, one of the generic v3 object endpoints. The HubSpot CRM API reference in the `hubspot` plugin of anthropics/claude-tag-plugins names its key properties as `hs_meeting_title`, `hs_meeting_body`, `hs_meeting_start_time`, `hs_meeting_end_time`, `hs_meeting_outcome` and `hs_timestamp`. As with the other engagement types (calls, emails, notes and tasks), `hs_timestamp` is required on create.

```
GET /crm/v3/objects/meetings/{id}?properties=hs_meeting_title,hs_meeting_body,hs_meeting_start_time,hs_meeting_end_time,hs_meeting_outcome,hs_timestamp
```